**Q: I've used Claude for the odd spreadsheet or slide request, but nothing systematic. Does Anthropic have any training on making it part of my regular work?**

Anthropic offers an on-demand webinar called "Best Practices: Claude for Excel and Claude for PowerPoint." It is meant for professionals who are ready to move beyond one-off prompts and make Claude a reliable part of how they work, from first draft to final deliverable. Anthropic describes its focus as the habits, setups and techniques that turn Claude from a helpful tool into "a true workflow accelerator." The featured speakers, all from Anthropic, are Dan Mason and Lina Moufarreh (Applied AI), Emily Gray (GTM) and Nicholas Lin (Head of Product for Financial Services).